A startup founder has one quarter of engineering time to improve an AI assistant that answers business questions, and she must decide which part of the job is really the hard one.

Anthropic's article "How Anthropic enables self-service data analytics with Claude", dated June 3, 2026, gives its authors' view. For agentic business analytics, where an AI agent answers questions on a user's behalf, they say the complexity lies mainly in the ambiguity of the data. They state the central problem as the "ability to map a user’s question to specific and up-to-date entities in our data model and know the correct way of working with them." If that can be done, the authors say, the resulting execution and SQL become trivial. By this reasoning, the founder's difficulty sits in the mapping rather than in the query writing.